**The probe-sdk skill's high-level scenarios**

The `probe-sdk` skill is part of the partner-built Zoom plugin in Anthropic's `anthropics/knowledge-work-plugins` GitHub repository, a Claude plugin for planning, building and debugging Zoom integrations. Its file `scenarios/high-level-scenarios.md` lists five uses for the Zoom Probe SDK, which runs diagnostic tests. In order, they are a meeting pre-join readiness gate, a video session quality predictor, support/triage diagnostic capture, managed device certification, and incident response validation. Each of the five is described in three short steps.